**Q: Claude Managed Agents, limited networking. If I allow a host just so the agent's fetch tool can read it, can code in the sandbox reach it too?**

Yes. A Managed Agents environment with `limited` networking has an `allowed_hosts` list, and it applies both to the session's sandbox and to the web tools `web_search` and `web_fetch` from `agent_toolset_20260401`. Any host you add there for the web tools is opened to the sandbox as well. For example, adding `docs.example.com` so that `web_fetch` can read pages on it also lets the sandbox reach `docs.example.com`. Before adding an entry, check that you're comfortable with the sandbox having access to that host, because the entry isn't scoped to the web tools.